**A "keep it off the public internet" warning on every gateway start**

*Our Claude apps gateway sits on a private address behind a VPN, yet each boot logs a `WARNING` about the public internet. Did we misconfigure something, and can I silence it?*

That line doesn't indicate a misconfiguration. The gateway writes this one `WARNING` reminder each time it starts, regardless of how your network is set up.

You can hide it by setting `CLAUDE_GATEWAY_LOG_LEVEL=error` in the gateway's environment, but weigh the cost first. At that level your log collector receives only the `ERROR` lines of the operational log, so every other warning and informational line disappears along with the reminder. Audit events aren't affected, because the gateway emits them at every log level.